A technical writer maintains a Claude Code plugin that drafts release notes. In her first test case she added an `owner:` line so teammates would know whom to ask, and the case now errors.

`claude plugin eval` (Claude Code v2.1.269 or later) treats an unknown key in a case's `prompt.md` frontmatter as an error. The accepted fields are `schema_version`, `name`, `description`, `tags`, `plugins`, `runs`, `expected_outcome`, `model`, `max_turns`, `timeout_seconds`, `allowed_tools`, `disallowed_tools`, `append_system_prompt`, and `env`.

Notes for people belong in `description` or `expected_outcome`, which aren't used at run time. She can leave out `schema_version`, the case format version, because `prompt.md` cases get `"1.1"` automatically.

```markdown
---
description: "Owner: docs team. Covers a minor release."
expected_outcome: Notes grouped into features and fixes
---
Draft release notes for a version that adds CSV export and fixes a login bug.
```